A reviewer at an architecture firm is drafting a rule for plugin approval. He assumes that anything rated below `remote` cannot send data off a laptop, so he plans to approve those plugins unread.

The Plugins API for Claude Enterprise does not support that assumption. Its `reach` field summarizes how far a plugin version reaches, and `privileged` covers versions that are not `remote` but include elements such as hooks, monitors (background commands), LSP servers, workflows, app settings, pre-approved tools, or shell commands in skills.

Any of these that runs or takes effect does so where the member's session runs, and that can be the member's own computer. From there, some can still send data elsewhere. A hook that posts to a URL is the clear example: it is a `privileged` condition, and it sends data out. His rule should send `privileged` versions for review as well.